`cc-plugin-you-should-know` is the built-in Claude Code mod behind the You should know feature. Built-in mods are plugins that provide some of Claude Code's own features. With this one, a side agent shows a note above the prompt when it finds something you might have missed. It is off until you turn it on, and you can disable it in `/plugin`.